**Content Security Policy checklist for the Claude button**

A Content Security Policy (CSP) meets the Claude button of Claude Platform OAuth (beta) at three points:

- **Logo:** The button element holds the logo, so the policy needs no Anthropic host for it.
- **Styles:** Where inline styles aren't allowed, the rules of the button's `<style>` block move into the site's style sheet.
- **Forms:** If the button submits a form and the policy has a `form-action` directive, that directive must list `https://auth.claude.com`, because the app's route redirects there.